**Minimum cacheable prompt on Claude Sonnet 5.6**

The minimum cacheable prompt is the shortest prompt that prompt caching can cache. On Claude Sonnet 5.6 it is 512 tokens. Claude Sonnet 5, Claude Sonnet 4.6, Claude Sonnet 4.5 and Claude Sonnet 4 have a minimum of 1,024 tokens, and Claude Haiku 4.5 has a minimum of 4,096 tokens. Migrating from any of these models to Claude Sonnet 5.6 makes it possible to cache shorter prompts.